**Parsing procedure for cited "field: value" answers from Claude**

The parsing procedure turns a Claude API response that has citations and one line per field into data. It first joins `text` blocks into lines in order and attaches each block's `citations` to every line the block touches, because a cited block can hold only a value or a whole line. This Python code works on the response's JSON `content` list:

```python
lines = [{"text": "", "citations": []}]
for block in content:
    if block["type"] != "text":
        continue
    for i, part in enumerate(block["text"].split("\n")):
        if i > 0:
            lines.append({"text": "", "citations": []})
        if part:
            lines[-1]["text"] += part
            lines[-1]["citations"] += block.get("citations") or []
```

Lines without a colon are then skipped. The rest are split at the first colon and trimmed, and unrequested names are dropped.